**`read_page` output: who applies the 50,000-character cap**

`read_page` returns a page's accessibility tree in the Claude API's browser use tool (`browser_toolset_20260801`), and its output should stop at 50,000 characters. The executor, meaning your code that runs each call in your browser, does the trimming and states the cap in the text it returns. With that notice, Claude can ask again with a smaller `depth` or with a `ref` that confines the read to one subtree. Bounds and conventions of this kind are described to Claude by the API but never enforced by it, which leaves applying them to the executor.